**Switching from chatting to approving changes the body, not the URL**

Sending a prompt, reporting what a custom tool produced and answering a call that paused for approval look like different jobs. In the Claude Managed Agents beta (`managed-agents-2026-04-01`) a raw HTTP client does all three at one address. What varies is the object inside the top-level `events` array, whose `type` reads `user.message`, `user.custom_tool_result` or `user.tool_confirmation` respectively. The shared endpoint is `POST /v1/sessions/$SESSION_ID/events`, and a prompt body looks like this:

```json
{ "events": [{ "type": "user.message", "content": [{ "type": "text", "text": "Review the auth module for security issues" }] }] }
```